The error `key_profile_mismatch` belongs to Enterprise Frontier Safeguards (EFS) on Claude Platform, where a platform that offers EFS to its customers can receive it while attaching a customer's key. It directs attention to one field on the external key, `user_profile_id`. That field is `userProfileId` in Java, `userProfileID` in PHP, and `UserProfileID` in C# and Go. If the value is wrong or missing, and no workspace uses the key, the platform can delete the external key and add the customer's key again.